**Decision guide: what to send when the user writes while an async tool runs**

This guide covers async tools on the Claude Messages API, where a slow call is first answered with `status: "running"` and its outcome follows in a late result, a later `tool_result` with the same `tool_use_id`. The situation is that Claude has ended its turn with a call still running: the response had `stop_reason` `end_turn` and contained no tool call, which is normal and leaves the work open. While your application waits, the user types something new.

| Is a result ready? | Model | What to send |
| --- | --- | --- |
| No | Any | The user's message as usual. The call stays running. |
| Yes | Claude Haiku 5.5 | The result in a request of its own, then the user's text after Claude's response. |
| Yes | Other models | One message with the result first and the user's text after it. |

The combined message looks like this:

```json
{
  "role": "user",
  "content": [
    {"type": "tool_result", "tool_use_id": "toolu_01", "content": "Job 12: FAILED test_login"},
    {"type": "text", "text": "Which test should I fix first?"}
  ]
}
```

Claude Haiku 5.5 gets separate handling because it disregards a late result more often when the user's text shares the message with it. Splitting the two takes one more request.

One check comes before these choices. If the response that ended the turn was empty, with no blocks in `content`, keep it out of `messages`. The API would accept it with the late result following, but Claude might then call the `wait` tool and leave the result unreported.